**Two `tool_use` blocks for the same migration. Bug on my side?**

*I returned `"running"` for a database migration, sent the result afterwards, and Claude requested the migration again. Messages API, async tools.*

Not necessarily. In rare cases Claude calls the same async tool a second time and doesn't use the late result, the follow-up `tool_result` that you sent for the first call.

A migration changes something, so the repeat call has to be safe, and the same applies to any tool whose second run would cost money. Don't start the work again. If the first job is still going, you can answer the new call by returning that running job. If it has finished, return its stored result. Your application already tracks the running calls, so the tool handler is the place for this check.